When deciding where an unrelated step or job should live, put it in a workflow separate from the security scan, and set `persist-credentials: false` on each `actions/checkout` step. The separation matters because the scanning action alters the runner and places trust in previous runs of the workflow that contains it. Both requirements are among the listed limits of the Claude Security GitHub Action from `anthropics/claude-plugins-official`.